**Q: What's the shape of an inline MCP server entry in a Claude Code plugin manifest?**

Set `mcpServers` in `.claude-plugin/plugin.json` to an object keyed by server name. In the plugin-dev manifest reference's example, the server is called `github` and carries `command`, `args` and `env` entries:

```json
{
  "mcpServers": {
    "github": {
      "command": "node",
      "args": ["${CLAUDE_PLUGIN_ROOT}/servers/github-mcp.js"],
      "env": {
        "GITHUB_TOKEN": "${GITHUB_TOKEN}"
      }
    }
  }
}
```

The `command` is `node`. The `args` array holds the path of the server script, written with the portable path reference `${CLAUDE_PLUGIN_ROOT}`. The `env` object sets `GITHUB_TOKEN` to `${GITHUB_TOKEN}`. The reference suggests this inline form for simple plugins with one server, under 20 lines.